Hana is an independent inventor who holds several software patents. She would like to add code to Anthropic's Terraform provider but needs to know whether doing so opens her whole portfolio to others.

The grant is narrower than that. Section 3 of the Anthropic Terraform project's Individual Contributor License Agreement (CLA) v2.2 applies only to patent claims that are licensable by the contributor and necessarily infringed by the contribution alone, or by its combination with the Work (the Anthropic product) to which it was submitted. For those claims, Hana would grant Anthropic, PBC and recipients of software it distributes a perpetual, worldwide, non-exclusive, no-charge, royalty-free patent license, irrevocable except as stated in section 3. The license permits them to make, have made, use, offer to sell, sell, import and otherwise transfer the Work.